**Side by side: the two key types that call the Compliance API**

Two kinds of key work with the Compliance API, and they are managed in different products. The prefix tells them apart.

| | Compliance Access Key | Console Admin API key |
| --- | --- | --- |
| Prefix | `sk-ant-api01-` | `sk-ant-admin01-` |
| How scopes are set | Selected at creation | Determined by when the key was created; none are selectable |
| Listed and deleted in | **Keys** section of the claude.ai API settings page (**API** under **Organization settings**) | Admin keys page of the Claude Console, `platform.claude.com/keys/admin-keys` |
| Scopes shown in the settings page | The **Scopes** column | No selectable scopes |

The `sk-ant-api01-` prefix strictly identifies an Enterprise Admin API key. "Compliance Access Key" is the name for one whose scopes are all Compliance API scopes.

Deletion works the same way for both types. The key stops working on the next request, and no grace period follows. A Compliance Access Key never expires by itself, so it remains usable until someone deletes it.

Those rules set the order for replacing either type without an outage. First create a key with the same scopes, then switch the integration to it, then verify that the integration succeeds, and delete the old key last. For a Compliance Access Key, the **Scopes** column of the old key shows what to select for the new one.

A replacement Console Admin API key offers nothing to select, and it may end up with more reach than the key it replaces. If it is created while the Safety Cases API is available to the organization, it also receives the scopes for Safety Cases.